# Diagnosing "too slow" and "too expensive" on Claude Platform

Complaints about speed and cost have different causes, and Claude Platform has a separate feature for each. Identify the cause first.

**The text itself arrives slowly.** Fast mode delivers up to 2.5 times more output tokens per second. Two conditions apply: only supported models offer it, and it carries premium pricing.

**The agent fetches independent facts one at a time.** With parallel tool use, Claude can call several tools in one response, for instance weather, traffic and calendar lookups at once.

**A long chain of tool calls keeps returning to the model.** Programmatic tool calling lets Claude call your tools from code in the code execution container. This replaces the pattern of one model round trip for each call.

**The task needs a capable model only at a few moments.** The advisor tool assigns generation to a faster executor model, which can consult a more capable advisor model mid-generation for a plan or a course correction.

**Cached prompts expire between requests.** Prompt caching reuses a prompt prefix from a recent request, and its default lifetime is 5 minutes. When requests are spaced further apart, a 1-hour duration is available. Its cache write price is higher than that of the 5-minute default, so compare that against how often the prefix would be reused.

**The bill is high and no one needs the answers immediately.** Batch processing takes many Messages API requests as one batch, processes them asynchronously, and charges half the standard price.

Fast mode and batch processing sit at opposite ends: the first pays more for output speed, and the second accepts asynchronous results for a lower price.